Before letting an AI coding assistant loose on the codebase of a laundromat kiosk app, a developer starts drafting a wrapper script. Its job is to switch off every capability that the team's Azure-hosted Claude deployment would refuse.

For Claude Code, that script is unnecessary. Claude Code detects that a Microsoft Foundry deployment is hosted on Azure and adapts its feature set automatically.

The adjustment matters because Azure hosting, one of Foundry's two hosting options alongside hosting on Anthropic, supports fewer features. It lacks code execution, Agent Skills, programmatic tool calling, the Files API, and web search or web fetch versions later than `web_search_20250305` and `web_fetch_20250910`. The detection described here is Claude Code's own behavior. If the kiosk app itself sends a request using one of those features to the Azure-hosted deployment, it still receives `400 Bad Request`.